Some cases are missing from Aiko's export. Her loop asks for 50 at a time and stops as soon as a response holds fewer than 50, assuming it has reached the end.

That assumption fails on List Review Cases (`GET /v1/compliance/review/cases`), the Claude API's beta endpoint that lists Anthropic's cases about flagged messages. A page can be short or even empty while more remain. The end is marked by `next_page` being null.

The `limit` parameter sets the page size, from 1 to 100, with a default of 20. For the first page she leaves `page` out. After that she sends the previous response's `next_page`, an opaque cursor, as `page`:

```bash
curl -G https://api.anthropic.com/v1/compliance/review/cases \
    -d limit=50 \
    --data-urlencode "page=$NEXT_PAGE" \
    -H 'anthropic-version: 2026-10-21' \
    -H "Authorization: Bearer $ANTHROPIC_API_KEY"
```

A cursor works only with the filters and sort order of the request that returned it.